The 15-day wait for a late Activity Feed activity has two possible starting points in the Compliance API's daily Security posture check. If the endpoint shows an attestation that your stored activities do not cover, count from its `attested_at`; that case is decision-table row 10. If the entry is `failed` with `current_value` `null` and your store is missing the `control_failed` attestation, count from the first run on which the `status` showed. That second case is row 11, and when nothing arrives in time you store its placeholder, the stand-in for the missing activity.